The /draft-response skill in Anthropic's customer-support plugin includes audience and length among the quality checks that Claude runs before presenting a drafted customer reply. The draft has to be appropriate for the stakeholder level, which the skill describes as "not too technical for executives, not too vague for engineers". Its length also has to suit the channel, meaning shorter for chat and fuller for email.